**Claude computer use: where are the click position and the text to type?**

Both are in the `input` object of the `tool_use` block. With `computer_toolset_20260801` on the Claude API, each desktop action is its own member tool, the block's `name` says which one, and `input` holds that action's arguments. Three examples show the pattern:

```json
{ "name": "left_click", "input": { "coordinate": [512, 742] } }
{ "name": "type", "input": { "text": "pictures of cats" } }
{ "name": "screenshot", "input": {} }
```

These lines are trimmed; full blocks also have `type`, `id` and `"toolset_name": "computer"`. A click supplies a two-number `coordinate` array, typing supplies a `text` string, and the screenshot call shown has an empty object. Your handler should accept that empty `input` as a normal call.